**Stopping forwarding that a Claude Desktop terminal inherits**

If a Claude Desktop terminal, or a command that starts with `!`, has forwarding on macOS or Linux, it may have joined an `ssh` connection that the user shares, and it retains what that connection forwards. Shared connections come from `ControlMaster` with `ControlPath`. To shut the forwarding off, edit the SSH config on the user's computer and delete the settings that enable it for the connection's host, and afterward close the connection:

```bash
ssh -O exit <host>
```

Expect everything else that uses the shared connection to close with it.